**I'm new to the Claude API and just want something I can paste into a terminal to check which credentials a vault holds. What would that look like?**

Set `VAULT_ID` to your vault's identifier and `ANTHROPIC_API_KEY` to your API key, then run this curl command against the beta List Credentials endpoint:

```bash
curl https://api.anthropic.com/v1/vaults/$VAULT_ID/credentials \
    -H 'anthropic-version: 2026-10-21' \
    -H 'anthropic-beta: managed-agents-2026-04-01' \
    -H "Authorization: Bearer $ANTHROPIC_API_KEY"
```

The API key travels as a bearer token in the `Authorization` header, while the other two headers name the API version and the beta. Since this call sends no query parameters, the defaults apply: you get the first page, with at most 20 credentials, newest first, and archived credentials are left out.